Enterprise Frontier Safeguards, available only to organizations that qualify, lets an organization keep zero data retention when the Claude API refuses a call to a model that requires 30-day data retention. That refusal is normally a 400 `invalid_request_error` stating that the organization or workspace must have data retention enabled. It is one option among several; another is calling a model that doesn't require retention, such as Claude Opus 5.5.